Two jobs on the Claude API share one message format: introducing a tool the conversation has never had, and giving an existing tool a changed description or schema under the same name. In both cases, write out the full entry as it would appear in `tools` (name, description, `input_schema`), place it in `definition`, and wrap it like this:

```json
{
  "type": "tool_addition",
  "tool": {
    "type": "tool_definition",
    "definition": {
      "name": "search_orders",
      "description": "Find orders by customer email.",
      "input_schema": {
        "type": "object",
        "properties": {"email": {"type": "string"}}
      }
    }
  }
}
```

That `tool_addition` block belongs in a newly appended `role: "system"` message, and the request needs the `inline-tools-2026-09-15` beta header.